Name, logo, homepage, and redirect URIs are the four settings of a live Linked billing app (Claude Platform OAuth, beta) whose change goes to Anthropic for review. Editing any of them restricts new connections to test users, the people on the app's **Test users** list, until Anthropic approves. A rejection doesn't lift the restriction. Permissions and client authentication can be changed without starting a review. Organizations with invoiced billing, which Anthropic invoices for API usage, are the exception: no change of theirs starts a review.